**Permission mode when resuming Claude Code from a terminal**

Permission mode is restored, apart from certain exception cases, when Claude Code loads a session from its transcript in a terminal, without `-p`, through one of these commands:

```bash
claude --continue
claude --resume <session-id>
claude --resume <name>   # when the name matches one session
```

Passing `--permission-mode` or `--dangerously-skip-permissions` overrides the restored mode. The session picker, `/resume`, and resuming with `claude -p` are treated as separate cases.